**Q: Zoom CoBrowse agent desk, error 30308. That's a PIN lookup failure, correct?**

Correct. On the Zoom-hosted CoBrowse agent desk, error code `30308` means that the pincode is not found, and it appears with the message `Cobrowse code not found`. The pincode is the PIN that an agent uses to join a session the customer has started. The troubleshooting guide in the cobrowse-sdk skill of the Zoom plugin for Claude lists the error under the heading "Agent Desk Error `30308` (Pincode is not found)". The same `Cobrowse code not found` message also appears in the guide as a symptom of an integration that displays two different PIN values.